**Skipping the git install on Claude Desktop on 3P devices**

An administrator who hosts a plugin marketplace in a git repository can leave git off devices once they run Claude Desktop 20.12914.0 or later. Two cases still call for it: a marketplace entry with `credentialKind` set to `"userGit"`, and any marketplace that a user adds in **Code**. In those cases, and on versions before 20.12914.0, the device needs the Xcode Command Line Tools on macOS, the `git` package on Linux, or Git for Windows on Windows.